# `read_network` and `screenshot` compared

The browser toolset in the Claude Platform's beta Messages API includes two tools whose inputs have the same single parameter but whose results differ.

| | `read_network` | `screenshot` |
|---|---|---|
| What it does | Returns recorded network requests, one line per entry | Captures the current browser viewport |
| Input type | `BetaBrowserReadNetworkInput` | `BetaBrowserScreenshotInput` |
| Parameter | optional `tab_id` | optional `tab_id` |
| Config override object | `BetaBrowserReadNetworkConfig` | `BetaBrowserScreenshotConfig` |

**Time span.** A `screenshot` call concerns the viewport as it currently is. A `read_network` call covers a period: it returns the requests recorded since the driver attached to the tab and since the last read. Every line reports the method, URL, status, MIME type and timing of a request.

**Reading an empty result.** For a tab that existed before the driver attached, an empty `read_network` result does not mean that the tab had no traffic.

**Choosing a tab.** Both tools take `tab_id`, a string or null that names the tab to act on. When it is omitted, the active tab is used. The `read_page` tool, which returns a page's accessibility tree, treats `tab_id` the same way. An empty input, `{}`, therefore points any of these three tools at the active tab.

**Configuration types.** The API defines an object of config overrides per tool, separate from the input type. Besides the two in the table, `BetaBrowserReadPageConfig` holds the overrides for `read_page`, and `BetaBrowserRightClickConfig` holds those for the `right_click` tool.